Suppose a repository contains no Terraform configuration at all, and its owners want to start managing Claude Managed Agents resources. Should they bring in Terraform and the beta Anthropic provider just for this? The recommended answer is no. When Terraform isn't part of the project yet, the preferred route goes through `ant`, the Anthropic CLI, and the specific command to use is `ant apply`.